**Grouping by `user_profile_id` in the Usage and Cost Analytics API**

`user_profile_id` is the grouping that makes the Usage and Cost Analytics API return one row for each user profile. It works on the usage endpoint and on the cost endpoint. Two conditions apply: it must be the only grouping, and `time_bucket_width` must be left out. A profile appears only if it had usage in the requested time range. For a Linked billing app in Claude Platform OAuth (beta), each customer has a user profile, so the rows map to customers.